On the task board of a crop-monitoring startup sits a ticket titled "publish signing keys so Anthropic can check our tokens." The team's Cloud Run service will use Google identity tokens to reach the Claude API, and someone assumed verification needs extra plumbing in their project.

The ticket can be closed. With Workload Identity Federation (WIF), Google Cloud identity tokens carry the issuer `https://accounts.google.com`, and Anthropic validates them directly through standard OpenID Connect (OIDC) discovery. Google publishes its discovery document publicly, so no extra Google Cloud configuration is required for validation.

The work happens on the Anthropic side, where the team registers a federation issuer in discovery mode:

```json
{
  "name": "gcp",
  "issuer_url": "https://accounts.google.com",
  "jwks": { "type": "discovery" }
}
```

This one issuer covers Cloud Run, Compute Engine, Cloud Functions, App Engine, and GKE with Workload Identity.